A backend developer leaving for lunch writes "Babysit this PR until it merges" to Claude in Slack. In her head, that means the reviewers have approved, their open comments are handled, and she has had the last look. Only the merge made it into her message.

Claude Tag, which is Claude working in Slack threads, needs the whole end condition spelled out. Her short wording can produce a merge the moment approvals arrive, before the open review comments are addressed. If the full condition has three parts, all three belong in the task:

```text
@Claude babysit this PR. Done means approvals are present, review comments are resolved, and I have given my final go-ahead.
```

Such wording steers Claude without restricting it, so a merge that must wait for her also needs an enforced control such as branch protection.